A concert finder turns on online lookups only when a fan asks about tonight's shows, and it offers a quicker response mode to premium members mid-chat. Each flip makes the following request more expensive than the ones around it.

Both switches interact with Claude prompt caching, which stores a prefix in three levels: `tools`, `system` and `messages`. Enabling or disabling web search modifies the system prompt, so the system cache and the messages cache are invalidated. Switching between `speed: "fast"` and standard speed invalidates those same two levels. In both cases the tools cache stays valid.

After either flip, the long instructions and chat history have to be processed again rather than read from the cache. Choosing the web search state and the speed setting at the start of a conversation, and keeping them, preserves the system and message entries.